**Orientation notes for a new engineer: Messages API features by area**

Some Claude Platform features work across its APIs, while others belong to the Messages API. These notes cover three areas of the Messages API group.

**Clients.** OpenAI SDK compatibility lets code written with the OpenAI SDK call the Claude API; its purpose is testing and comparing models. Apple Foundation Models is a Swift package through which Claude serves as a language model in Apple's Foundation Models framework.

**Delivery of requests and responses.** Message threads transmit only the new messages on each request, so long-running agents see their first token sooner, particularly in long conversations. Message streaming delivers the response incrementally over server-sent events. Fine-grained tool streaming extends this to a tool's input, which reaches your client as it is written, without prior buffering or JSON checks on the server. One exception applies: on models later than Claude 5.5, a strict tool's input can arrive in larger parts or all at once. Resumable Messages picks up a long response where it stopped, using a resumption token. A related platform feature, streaming refusals, ends a stream with `stop_reason` `"refusal"` when streaming classifiers halt it for a possible policy violation.

**Safety arrangements.** Enterprise Frontier Safeguards gives eligible organizations Zero Data Retention (ZDR) when they use Claude's most capable models. Encrypted copies of prompts and responses, called Sealed Safety Data, go to storage the organization owns. Anthropic Human Review is always off, which leaves the cases flagged by automated safety monitoring to the organization's own team. The Safety Cases API lets that team's tools list Safety Cases, read the flagged messages and submit a response. An approved company may also offer these safeguards to its own eligible customers.